**Do I still need a beta header to create user profiles on the Claude API?**

*My older code sends `user-profiles-2026-08-18`. I assumed every call to `/v1/user_profiles` needs something like that.*

The reference example for Create User Profile sends no beta header at all. It uses three headers, with the API key passed as a bearer token:

```bash
-H 'Content-Type: application/json' \
-H 'anthropic-version: 2026-10-21' \
-H "Authorization: Bearer $ANTHROPIC_API_KEY"
```

The `user-profiles-2026-03-24` and `user-profiles-2026-08-18` beta headers are legacy, and they change the request shape: under them `external_user_details` is not accepted, and the top-level `external_id` is used instead. The response differs too. The `programs` object is present when the request sends no user-profiles beta header, while `user-profiles-2026-09-04` and earlier serve `trust_grants` in its place.